A long database search may still be working when the other tools that Claude requested in the same Claude API response are done. If the tools are async, the application can send its one `user` message with all the results anyway and report the search's outcome in a message further on. The entry that stands for the slow search in that first message is called a running result.